**A full disk can block Bash and PowerShell commands entirely**

Claude Code saves the output of every Bash or PowerShell command to a file, and that file lives under its temporary directory. With the volume full, or your quota on that volume used up, the file cannot be made and the command is never launched, so it has no effect at all. In v2.1.309 and later, the result Claude receives points to the location, for instance `The command was not started: this computer's disk is full (ENOSPC) on the volume holding /tmp/claude-501 (Claude Code's temporary directory)`.